**How do I review everything in a Claude Code session before sharing it? The tool calls are all collapsed.**

Switch the cloud or Remote Control session to the **Verbose** view, which expands tool calls. On claude.ai or in Claude Desktop:

1. Open the **⋯** menu that follows the session title.
2. Select **View options** or **Transcript view**. When neither one appears, select **More** first.
3. Select **Verbose**.
4. Read the conversation with its tool calls, watching for credentials, file contents, connector results and web content.
5. If Claude used subagents, open each subagent's row in the conversation to read its work.

Where **Verbose** still shows only a card, assume recipients can read the tool input and result behind it. A session with anything they shouldn't see should stay **Private**.